**Where a Claude Code subagent gets its permission mode**

A subagent in Claude Code takes on the permission mode of its parent session by default, as stated in the release notes for version 2.1.212. A value passed when calling the Task tool does not change this through the old parameter, because the same release deprecated that parameter and made Claude Code ignore it. The deprecated parameter is `mode`.